**Telling typed prompts apart from CLAUDE.md and skill text**

*I'm counting what users typed in Claude Code by filtering on `role: "user"`. The totals look inflated. Is there a flag for injected instructions?*

The `user` role covers more than typed prompts in a Compliance API local session transcript (a session on a user's machine, Claude Enterprise only). Project instruction files such as `CLAUDE.md` show up as ordinary user-role content. Skill content appears whenever the client sends it as message content, and it isn't distinguished from other user text. Tool results and the `[system prompt content not shown]` marker can also carry the `user` role; those are recognizable by the `tool_result` block type and the `synthetic_marker` provenance. Instruction files and skill text look like regular user content.